One product can be both the enterprise identity provider that issues an Identity Assertion JWT Authorization Grant (ID-JAG) and the authorization server that accepts it in MCP Enterprise-Managed Authorization. An open-source option that does so, with Available status in each role from version 1.0 onward and its own guide to the extension describing the two roles, is an IAM project under LF Decentralized Trust called ThunderID.